**Q: My impression is that the OpusClip plugin's clip tools are read-only, so Claude can look at clips but has nothing for changing them. True?**

That impression is mistaken. The OpusClip plugin for Claude, which makes short clips from long videos, lists tools for both reading and editing clips. They include:

```
opusclip_list_clips
opusclip_describe_clip
opusclip_get_transcript
opusclip_get_editing_script
opusclip_apply_editing_script
opusclip_create_censor_job
```

The first four are named for retrieval: listing clips, describing a clip, getting a transcript and getting an editing script. The last two, `opusclip_apply_editing_script` and `opusclip_create_censor_job`, are named for making changes. The plugin's Claude marketplace listing also says that users can refine edits with reframing, auto-captions and censoring of sensitive moments.